**A conversation about where Agent Skills actually run**

A new engineer asked a colleague to explain what happens physically when Claude uses an Agent Skill, a packaged set of instructions and files for a specialized task.

"Start with two boxes," the colleague said. "The first is the agent configuration. It holds the core system prompt, the equipped Skills, and the equipped MCP servers, which connect to remote MCP servers elsewhere on the internet. The second is the agent's virtual machine, which offers Bash, Python and Node.js."

"Which box has the Skill's files?"

"The virtual machine. A directory such as `skills/pdf/` sits in its file system with `SKILL.md`, `forms.md`, `reference.md` and `extract_fields.py` inside. It's a code execution environment, so Claude can access files, issue bash commands and execute code. On the Messages API, that's why you include the code execution tool: Skills run in its container."

"How does Claude open those files?"

"With the same bash commands you'd use to move around your own computer. When a request matches the Skill's description, Claude reads `SKILL.md` through bash. The body of that file is the procedural knowledge, meaning workflows, best practices and guidance, and it isn't in the context window until that read happens."

"What if `SKILL.md` mentions another file?"

"Claude issues further bash commands to read it, whether it's a forms guide or a database schema. Executable scripts are treated differently. Claude runs them through bash and gets back only their output."